Exact Quote is a feature of GC AI, the Claude-powered platform for in-house legal teams, that links conclusions directly to source text so lawyers can trace each finding to its origin. It reflects verifiability, a central design principle of GC AI. Alongside it, integrated search surfaces primary and secondary legal materials and produces complete citations to specific statutes, regulations, and official guidance.